At a twelve-person startup, one generalist writes the public posts, answers existing customers and drafts the team's weekly update. He wants guidance on how each should sound. The guideline template in Tribe AI's Brand Voice plugin for Claude Cowork contains a Tone-by-Context Matrix that rates contexts on formality, energy and technical depth, and three of its rows match his work. Social media gets low-medium formality, high energy and low technical depth, with the key principle "Brevity and personality". Customer success gets medium formality, an energy setting of "Warm" and medium depth, with the principle "Empathy and competence". Internal comms get low formality, medium energy and a depth marked "Varies", with the principle "Authentic, less polished". Of these three, the team update is the least formal and the customer replies the most formal.